# Troubleshooting: A Working Group Lead Closed My MCP SEP

**Situation.** You wrote a SEP, one of the numbered proposals in the Model Context Protocol (MCP) project. The Lead of a Working Group (WG) closed it, and that person is not a Maintainer. The rules below come from SEP-2148, the MCP Contributor Ladder, created 2026-01-15 and preserved at Final status as the design was accepted.

**Was the closure allowed?** It can be. WG Leads may triage SEPs in their scope area, and triage includes closing proposals that do not fit the WG's roadmap. The Lead's lack of Maintainer status is not a defect, because WG Lead and Interest Group (IG) Facilitator are leadership positions that do not require it.

**What to check.**

1. Confirm that the SEP falls within that WG's scope area.
2. Look for the rationale. A closure must come with a documented one.

**What you can do.** Authors may appeal a closure to the Core Maintainers. If you are looking for a sponsor for a proposal, both WG Leads and Maintainers may sponsor SEPs.

**What the Lead cannot do.** WG Leads and IG Facilitators have authority over how their group operates, but they have no authority to approve the spec. Their role is about facilitation and coordination, so those who are not Maintainers work with Maintainers on merge decisions.

**Where the remaining group rules are.** SEP-2149: MCP Group Governance and Charter Template sets out participation tiers, decision-making, meeting requirements and lifecycle for WGs and IGs.

**Other ways to contribute to the spec.** SEP authorship and co-authorship belong to the specification work pathway toward advancement, which also includes drafting or refining spec text, protocol design participation and compatibility analysis.